**How do I make the Claude apps gateway log less without losing security events?**

*Our gateway logs are noisy. If I turn the verbosity down, do I lose the audit trail as well?*

No, the audit trail stays. The Claude apps gateway writes two streams to stderr: operational logs (boot messages, warnings, upstream errors) and audit events (one JSON line per security-relevant event). The `CLAUDE_GATEWAY_LOG_LEVEL` environment variable controls only the first stream. It takes one of four values: `debug`, `info`, `warn`, or `error`. When you don't set it, the gateway uses `info`.

To cut the noise, set `CLAUDE_GATEWAY_LOG_LEVEL=warn` or `CLAUDE_GATEWAY_LOG_LEVEL=error`. Audit events are emitted whichever of the four levels you pick, so even `error` leaves them in place.